**Q: Do Anthropic's sales reps have to kick off every skill in their Cowork plugin by hand, or can things run on a timer?**

They can run without a manual start. The Sales plugin that Jared Sires built for Anthropic's sales team is a package of skills and MCP connectors that reps install in Claude Cowork, and it integrates with Cowork's scheduling feature. That integration lets a rep queue skills to run automatically. According to Anthropic's June 5, 2026 article about Sires's work, the plugin gave a new hire 20-plus skills wired into tools such as Salesforce, Gong, Gmail and Google Calendar, and scheduling is the part of the package that lets reps line skills up to run on their own.